The cold-start-interview skill in Anthropic's privacy-legal plugin (claude-for-legal) tells Claude not to write a data processing agreement (DPA) playbook from generic positions. If the team hasn't negotiated many DPAs, Claude is to say so in the config CLAUDE.md, the file that holds the team's practice profile, using this note:

```
[POSITIONS UNTESTED — this team hasn't negotiated many DPAs yet. Treat as starting points, not settled positions.]
```